**My connectors and plugins vanished after our Claude Desktop migration to Claude Enterprise. Do I have to redo them?**

Yes, several of them need setting up again by hand once Claude Desktop has moved from your cloud provider to Claude Enterprise. Reconnect your remote connectors, and add back any plugin marketplaces that are missing. Next, install the plugins you want from **Plugins** (claude.ai/customize/plugins) or **Customize > Plugins**, depending on which one your sidebar shows. Even when a marketplace migrates, you still install the plugins you want from it yourself.

Finally, supply any keys or sign-ins that your plugins and desktop extensions need. Local MCP servers, unlike remote connectors, migrate automatically, though some can be left for **Settings > Privacy > Import**.